`BetaManagedAgentsUserLocation` is an object type in the beta Agents API of Claude Managed Agents, the API whose endpoints start with `/v1/agents`. The object holds an approximate user location. Its stated purpose is search result localization, so the location it carries is an approximation of where the user is, supplied for localizing the results of searches.